**`tunnel-client` and `mcp-proxy`: two logs, two jobs**

Each install of a Claude Enterprise MCP tunnel stack writes two logs that matter for diagnosis. `tunnel-client` records `relay authenticated` when Anthropic accepts the connect token. `mcp-proxy` records failed TLS handshakes, and it also writes `request completed` lines whose `status` field holds your MCP server's response. A handful of commands against these logs, run on every install, separates a connection problem from a certificate problem or a fault in your MCP server. On a research preview tunnel, these checks require release 3.0.0 or later.